Full status line command output and similar high-volume diagnostics reach Claude Code's debug log file at the `verbose` level, while a noisy log can be quieted by moving up to `error`. Between those two are `debug`, the default, followed by `info` and `warn`. The minimum level written to the file is chosen with the `CLAUDE_CODE_DEBUG_LOG_LEVEL` environment variable, set in a shell or in a settings file.

```json
{
  "env": {
    "CLAUDE_CODE_DEBUG_LOG_LEVEL": "error"
  }
}
```